A payments team has refined its own incident report layout and investigation steps over years. Its tech lead wants @Claude in Slack to follow them in place of a stock format.

The `claude-tag-oncall` plugin from `anthropics/claude-tag-plugins` supports this through the team's runbook doc or repo. He asks "@Claude set up oncall" in the team's public monitoring channel, which runs the `oncall-init` skill. When setup reaches a doc or repo carrying standing instructions, such as a CLAUDE.md or a doc laying out the investigation process or report formats, it asks whether to import them.

On a yes, every investigation reads that doc first. Its process and format instructions override the skills' built-in defaults, report templates included. One limit holds regardless of what the doc says: safety rules are never overridable.